**`old_str` and `new_str` as a pair**

`old_str` and `new_str` describe the edit in a `str_replace` call from Claude's text editor tool (`str_replace_based_edit_tool`, Messages API). `old_str` is the text being replaced, and it has to match the file exactly, whitespace and indentation included. `new_str` is the text put in its place.

```json
{
  "command": "str_replace",
  "path": "primes.py",
  "old_str": "    limit = 100",
  "new_str": "    limit = 500"
}
```

The four leading spaces in this `old_str` are part of the text that must be found in the file.